**When the GitHub App install is waiting for an owner's approval**

Claude Tag can fail to reach a repository because the GitHub App install still awaits a GitHub organization owner. If you lack that role, open `claude.ai/admin-settings/source-control`, follow **Not the GitHub owner? Send instructions**, and use **Copy message** in the dialog to get a request you can send to an owner. If you hold the role, **Review permissions** takes you to github.com to approve the install. The sign of this pending state is the organization's row in the **GitHub** section showing **Needs permissions** instead of **Connected**.